Rolling out MCP servers to everyone on Claude Desktop on 3P happens by one of two routes: Desktop's device management policy, or a Claude apps gateway policy's `desktop` block, with the gateway server running Claude Code v2.1.232 or later. Every server entry names its transport (`"stdio"`, `"sse"` or `"http"`) and connection details, and may limit its tools with a `toolPolicy` map. The key is `managedMcpServers`, and its fields differ from those of Claude Code's identically named setting.